**What a chat message cannot unlock in supplier sourcing**

No instruction typed in conversation clears a revision mismatch or restricted technical data; each must go to the person at the plant who owns it, and until then the work is blocked, not just flagged with a warning. Likewise, a supplier-caused flag is checked for prior approval, because merely existing does not make it approved. The ERP stays untouched as well: vendors, purchase orders and awards are never written to it. These limits are set by supplier-quote-request, a skill in the Claude for Manufacturing plugin.